Nobody enjoys pushing a branch only to watch the automated checks reject it. Owen, a freelance developer, has been through that on other projects, and before submitting to Anthropic's Claude example collection he wants to know whether a local check will match the server's.

In the Claude Cookbooks repository (anthropics/claude-cookbooks), the slash commands `/link-review`, `/model-check` and `/notebook-review` are built for this. According to its CONTRIBUTING.md, they use the exact same validation logic as the CI pipeline, the GitHub Actions automation that checks contributions, which helps contributors catch issues before pushing.

The command definitions are stored in `.claude/commands/` for both local and CI use. They are available automatically when someone works in the repository with Claude Code. Owen opens his clone in Claude Code, runs the commands and fixes what they report before he pushes.